`slash-command-test` is a custom slash command defined in the chief_of_staff_agent example, which sits in the `claude_agent_sdk` folder of Anthropic's claude-cookbooks repository on GitHub. The command lives in a Markdown file, `.claude/commands/slash-command-test.md`, inside the example's directory. A block of YAML frontmatter, meaning the metadata between two `---` lines at the top of the file, gives the command its name and describes it as an example of how a slash command works:

```yaml
---
name: slash-command-test
description: example of how a slash-command works
---
```